**Allowed workspace folders policy on SSH hosts**

The allowed workspace folders policy, which defines the folders permitted as workspaces, was updated for third-party (3P) deployments in Claude Desktop v1.22209.0 on 2026-07-16. From that version it also applied to Code sessions on SSH hosts. For those sessions, the policy was evaluated against the folders on the remote host.